Project five in Anthropic's "Seven security projects for defenders to start now" (December 18, 2026) makes an agent's security review mandatory on every pull request. That includes pull requests written by other agents, and it covers infrastructure as code and pipeline configuration. The review should run first in advisory mode on a few repositories and be tuned until developers trust its findings, then become a required check with a logged path for exceptions. As a first step, a team runs an agent's review against the pull requests that introduced the last 10 vulnerabilities found in its own code.